**Q: I'm tired of trying model, effort and prompt combos by hand against my eval. Does Anthropic ship anything that searches for me, without surprise spending?**

The Claude API skill has a `hillclimb` command for this. It drives an evaluation-based search over configuration changes; Anthropic's September 6, 2026 searches on tau2-bench retail tried effort levels, a model switch, and prompt edits. Before spending anything, it asks four questions, presents a plan, and waits for your approval. In Anthropic's first search, the last question opened with the size of a run:

`One pass over the full set is 114 cases x 1 rep on claude-opus-5, roughly 22 minutes.`

That plan left the user simulator, grader, caching, temperature, and tasks unchanged. Once approved, the search does spend money, on evaluation runs and on its own tokens.